**Retrospective: how we reverted a correct fix**

*System:* a research agent calling Claude Mythos 5.2 through the Claude API. This model has preserved thinking: a `thinking` block stays valid only if the `system` prompt, `tools` and messages before it come back unchanged.

*What happened.* Our replay probe, which re-sends recorded conversations and counts dropped thinking blocks, showed early breaks almost everywhere. The diagnosis header named one cause, so we assumed one bug. We stopped re-rendering the system prompt, ran the probe again, saw the same breaks and reverted the change.

*What we misread.* The API does not enumerate the edits on a request. It reports the earliest one: the header gives the cause of the first failing block, and the kind says `multiple`. We had overlooked that value. Two further edits sat on the same request, and the drop count cannot move while any edit remains on the first-break pair (the two requests between which the history first changed). The reverted fix had been correct.

*Why this was predictable.* A harness that has grown over time usually has several causes on one request. In that situation the unit of work is the attribution line, not the pattern. An attribution line is one line printed by `prefix_diff.py` when it compares the first-break pair.

*What we do now.*

1. Run `prefix_diff.py` on each conversation's first-break pair.
2. Rank the printed lines.
3. Fix each line as a separate diff. One cause per diff lets us back a change out cleanly and credit any measured effect to that change alone.
4. After a single fix, read the pair diff. An unchanged probe count is not grounds for a revert while other lines are still printed.